Containers in Claude Managed Agents are isolated compute instances for tool execution. Bash commands, file operations and code that an agent runs all execute inside one. Only the tools run there. The agent loop, meaning Claude together with its tool calls, lives on Anthropic's orchestration layer and acts on the container from outside by way of those calls.